# Briefing: the `openshell/` demo in claude-quickstarts

**What it is.** `openshell/` is a self-hosted sandbox demo for Managed Agents in the anthropics/claude-quickstarts repository. A host poller claims sessions and calls `on-work.sh`, which runs `ant beta:worker run` inside an NVIDIA OpenShell sandbox restricted by `policy.yaml`. The per-session token reaches the worker through stdin.

**Sandbox lifetime.** A sandbox is tied to its session. The script stops it once the worker exits and brings it back up for that session's next message. The first `[on-work]` log line ends in `(creating)` for a new session and `(restarting)` for a follow-up message.

**Extra prerequisites.** Beyond what the other poller demos ask of the host, this one requires Docker 28 or later and an `openshell --version` of 0.1.x, because 0.0.x has a different CLI. The gateway test is a successful `openshell sandbox list`. Avoid `openshell status` for this purpose, as it exits 0 even when no gateway is configured. If OpenShell is missing, the demo's README has a pinned install command, and the runbook directs Claude to ask before running it: the command installs a system package and starts the gateway as a user service.

**Expected results.** The agent's report shows whether the policy held.

| Attempt | Result |
|---|---|
| Write to `/workspace` or `/tmp` | Succeeds |
| `/etc/hi.txt` | `Permission denied` |
| `example.com` | `curl: (7) Failed to connect` |
| `/v1/models` | 403 with `"error":"policy_denied"` |

The three failures show the demo working and should not be fixed. OpenShell's own record of the two network denials is available with this command, where `$sandbox` is looked up as the README describes:

```
openshell logs "$sandbox" --source sandbox -n 500 | grep -E 'ALLOWED|DENIED' | grep -v SSH:
```